**We run a service where all our customers' chats sit in one database, and we replay them through whichever API account is handy. We're moving to Claude Haiku 5.5. Is that setup going to bite us?**

Yes, on any conversation that contains thinking blocks, the content blocks holding the model's reasoning. Claude Haiku 5.5 thinking blocks work only in the account that produced them or a linked account. When your service replays a stored conversation through some other account, the Messages API drops those blocks and the request succeeds without the reasoning, so no error alerts you. A single conversation store shared by several customers is exactly the pattern affected. Route each stored conversation back through the account that produced it.